A data engineer named Priyesh runs several helper agents at once in Claude Code. He is building a small add-on that should let him jump into one helper's conversation, read what it has done, and then return to where he was.

Claude Code 2.1.300 added a call for this to mods, the add-ons that extend Claude Code. `$.ui.view` takes an agent's ID and shows that agent's transcript in the main view when the user asks for it. Calling it again with an empty object goes back.

```js
$.ui.view({ agentId })  // show this agent's transcript in the main view
$.ui.view({})           // go back
```

Priyesh's add-on makes the first call when he asks to see a particular agent, and the second when he has finished reading.